A freelance web consultant is about to try a demo in which Claude browses websites, and the easiest path seems to be the browser she uses all day. The README of the Browser Toolset Quickstart (in anthropics/claude-quickstarts) warns against that. Its reason is that the pages the model visits affect what the model does next.

The README says to run the quickstart against a throwaway browser profile, inside a sandbox with egress controls (rules that limit outbound network traffic), and not against an everyday browser. Before pointing it at anything else, she should read "Running a browser toolset safely". That guide is in `browser-toolset.md` in the Anthropic SDK repository for each language: anthropics/anthropic-sdk-python for Python and anthropics/anthropic-sdk-typescript for TypeScript.